**Q: My app is built on the TypeScript Claude Agent SDK, and I'd love it if a user's choice of output style stuck around for the next time they open the project. Can the SDK save that for me?**

It can, through `updateSettings()`, a TypeScript-only method on the object that `query()` returns. It writes one allowlisted key to a settings file:

```typescript
await session.updateSettings("localSettings", { outputStyle: "Explanatory" });
```

That output style persists for the project's later sessions that load `local` settings. A session whose `settingSources` list leaves out local settings isn't among them.

This isn't a general settings editor. The `updateSettings()` reference names the key each settings source accepts, when the change takes effect, and the version requirements.